# Runbook: an email from Anthropic reports a failed bucket check

This runbook is for organizations that use customer-owned storage (their own Amazon S3 or Google Cloud Storage bucket) with Enterprise Frontier Safeguards (EFS). EFS is a beta feature, offered under the organization's agreement with Anthropic, such as the Internal use only terms, the Commercial Terms of Service, and the Service Specific Terms.

**1. Know who usually gets the message.** When a check fails, Anthropic usually emails the organization members who can manage encryption keys. Two platforms differ: on Claude Models on Google Cloud (Anthropic managed) and on Claude Platform on AWS, the email usually goes instead to the person who completed the organization's setup.

**2. Work out which check it was.** One check happens before a workspace first uses a bucket. The other runs once a day, on every bucket that a workspace uses and on every bucket labeled **Draining**.

**3. Look up the bucket.** Open platform.claude.com/data-controls/retention, the Data retention page in the Claude Console. Choose **Organization** at the top. Each bucket and its status are listed under **Storage destinations**.

**4. Interpret the label.** **Failed last check** means that the most recent check didn't pass. If no bucket shows that label, look at the **Draining** ones. A **Draining** bucket served a workspace in the past and serves none now. It keeps that label after a failed check, and its failures can still produce the email. It needs attention too, since the organization must keep both the bucket and Anthropic's access to it.

**5. Don't read a later pass too broadly.** The bucket's IAM roles for Transcripts and Safety Cases can be failing even when the daily check passes.